**Two ways a fork gets started**

Either Claude or the user can launch a fork, the Claude Code subagent that begins with the full conversation history. Claude does so on its own initiative while fork mode is on, which is the default (from v2.1.302, or v2.1.232 in an interactive terminal session). You can launch one regardless of that mode, for instance to draft tests while you continue implementing:

```text
/subtask draft unit tests for the parser changes so far
```

The opening words of the task become the fork's name. With agent view turned off, `/fork` replaces `/subtask` for this purpose.